Removing a Slack channel from Claude Tag usually requires that Claude be off first, and the place to switch it off is the channel, not the workspace that contains it. If Claude is still on, by a setting stored on the channel or one that it inherits, the removal request leaves the channel in place. The response in that case is `400` with the error code `slack_channel_enabled`. This behavior belongs to the Claude Tag API, a beta offered to Claude Enterprise organizations only.